**Q: My MCP server answers 421 to requests that come through our Claude Enterprise MCP tunnel. I already put the tunnel hostname in its allowed hosts, so what's left?**

The allowed hosts list needs the internal host and port. A 421 here means that the server refuses the `Host` header, and on requests from the tunnel proxy that header holds the host and port of the route's internal URL.

Find the internal URL in the route for this server, and add its host and port together, in a form like `docs-mcp.example.corp:8080`, to the server's allowed hosts. In the proxy log, this problem appears as `request completed` with status 421, because the proxy returns the server's response unchanged.